Two pressures meet inside enterprises, according to one Claude Marketplace listing. Security cannot keep sight of the agents that employees run and the MCPs, or Model Context Protocol connections, that they set up, and AI leaders are expected to drive adoption and prove ROI with no playbook to follow. The vendor making this argument is Runlayer. Its stated response is a "golden path" for every employee to build agents and hand off real work, where security and control come built in.